`owner_user_id` is an optional query parameter of the Claude API's List Plugins endpoint, `GET /v1/organizations/plugins`. Given a member's ID, which has the prefix `user_`, it returns only the Plugins in that member's personal plugin marketplaces. The ID of a removed member is accepted.

```
GET /v1/organizations/plugins?owner_user_id=user_01WxYzAbCdEfGhJkMnPqRsTu
```

The Plugins API is for Claude Enterprise organizations only, not Claude Platform (Claude Console) organizations or those with HIPAA readiness enabled.